**`AsyncAnthropic` in the session tool runner pattern**

`AsyncAnthropic` is the client class used when the Python SDK's session tool runner executes custom tools for a Claude Managed Agents session. It is imported from `anthropic` together with `beta_async_tool`, the decorator for tool functions such as `run_tests`. The runner is then created from the client's beta namespace with the session ID, the tool list and `max_idle=None`. The event loop that the developer runs beside the runner is written with the async client too.

```python
from anthropic import AsyncAnthropic, beta_async_tool

client = AsyncAnthropic()
runner = client.beta.sessions.events.tool_runner(session.id, tools=[run_tests], max_idle=None)
```